**Switching a message style on and off**

Testing a message style in the Claude Desktop app's Code tab takes three steps, with Claude Code v2.1.329 or later in that tab. Save the mod's `hooks/register.js`, `.claude-plugin/plugin.json`, and `hooks/hooks.json` under `~/.claude/skills/`, where a mod loads when a session starts. Disable other mods that call `$.theme.set`, because a later call would replace your theme. Then send a message in a new local session. To return to the normal look, take the mod's directory, such as `~/.claude/skills/bubbles/`, out of `~/.claude/skills/` and begin another session.